**If Claude hasn't opened my Skill yet, what is it going on when it decides to use it? A concrete sample would help.**

It goes on a short snippet. Until an Agent Skill is triggered, that snippet is the only part of it in the context window, appended after the agent's core system prompt. Here is the line for a custom Skill called `pdf-processing`, which is distinct from the pre-built `pdf` Skill:

```
pdf-processing - Extract text and tables from PDF files, fill forms, merge documents. Use when working with PDF files or when the user mentions PDFs, forms, or document extraction.
```

The first sentence lists abilities: text and table extraction, form filling and merging. The second says when to use the Skill. The body of `SKILL.md` loads only once a request matches.